The `text` block and the system message have separate jobs in a Claude Messages API agentic loop on Claude Sonnet 5.5 and Claude Haiku 5.5. The `text` block, after the last `tool_result`, holds the user's words. The system message, after that `user` message, holds the application's notices, such as reminders. A notice and the user's words never go in the same block.

```json
[
  {
    "role": "user",
    "content": [
      { "type": "tool_result", "tool_use_id": "toolu_01", "content": "12 passed, 0 failed" },
      { "type": "text", "text": "Also update the changelog before you finish." }
    ]
  },
  { "role": "system", "content": "The remaining token budget is now 20,000 tokens." }
]
```

This excerpt shows the end of `messages`.